Jonas asks a judge model to grade list-style answers and gets back free-form paragraphs that his regular expressions struggle to turn into numbers. He wants a verdict that code can count.

The F1 grader prompt in the Claude Cookbook's agentic search harness for the Messages API, run with `claude-opus-4-6` as the judge, solves this with structure. It passes the question, the correct answer with its type, and the response in XML tags, states that wording need not match exactly, and demands an exact reply format:

```
Your task is to evaluate whether a given response arrived at the correct answer.
Question: <question>{question}</question>
Correct answer (type: {answer_type}): <correct_answer>{answer}</correct_answer>
Response to evaluate: <response>{response}</response>
For each expected answer item, indicate whether it appears in the response.
Then list any answers in the response that are NOT in the correct-answer list.
Wording does not need to match exactly.
Reply in this exact XML format:
<evaluation>
<explanation>one sentence</explanation>
<correctness_details>
<item answer="expected_item_1" correct="true|false"/>
</correctness_details>
<excessive_answers>
<item>extra_item_if_any</item>
</excessive_answers>
</evaluation>
```

Each expected item gets a true or false verdict, extras are listed separately, and precision, recall and F1 are computed from those.